**Which retention terms apply when an MCP server arrives through a system message?**

A Claude Messages API request can bring in an MCP server's tools late in a conversation, using the beta headers `inline-tools-2026-09-15` and one `mcp-client` header plus a `tool_addition` block in a `role: "system"` message. Adding the server this way, and not through the `tools` array, leaves the retention question with the same answer. To learn how data in that request is retained, consult the data retention terms of the MCP connector, which stay in force for any request that uses it.